**Q: `agents.update()` throws a validation error when I add my existing "QA lead" to another agent's roster in Claude Managed Agents. QA lead has its own subagents. I figured nesting would just be ignored?**

It's rejected, not ignored. Multiagent sessions (beta) permit one level of delegation: a coordinator delegates to roster members, and a member must not have its own `multiagent` field. The platform enforces this instead of silently flattening the hierarchy, so rostering such an agent fails the create or update with a validation error. The rule covers both types that the member might carry, `multiagent_20261001` and the older `coordinator`.

To fix it, leave QA lead out and list its workers directly in the top coordinator's `subagents.predefined_agents`, which holds up to 20 unique agents.